**Code review: a request builder that rewrites its own prefix**

*Context: a Python coding agent on the Claude API targets Claude Fable 5.1. That model has preserved thinking, meaning each `thinking` block's `signature` binds it to the `system` prompt, `tools` and messages that preceded it, and the API requires a match on replay. The helper functions and variables below belong to the application.*

```python
system = base_prompt + "\nCurrent time: " + now() + "\n" + git_status()
tools = tools_from(connected_mcp_servers)
messages = history[-20:]
```

**Line 1.** The time and the git status are computed on every request, so `system` differs from what earlier blocks were signed against. Please check the rest of the prompt builder, and the first user message, for the same habit. Other usual suspects are the working directory, an account or user line, memory or instruction files re-read from disk, feature flags, model or client version strings, and token or turn counters.

**Line 2.** The array follows live state. If an MCP server connects after request 1, request 2 declares a different tool set. Plugins, permissions and feature flags cause the same drift, and so does any dynamic value rendered into a tool's description or schema.

**Line 3.** Keep-last-N removes messages that were already sent. It belongs to a family of history edits: sliding windows, client-side summaries, "micro-compaction" of old tool results, media caps, and context-length recovery after an error. If we replace the slice with a summary, note whether any turns get replayed verbatim after it, because the answer decides which fix applies.

Before filing these three as findings, confirm each by diffing consecutive captured requests or by reading the API's response.